Proof that a state migration works in the Anthropic Terraform provider has to come from the pull request, because CI flags a changed type, shape or name even after a good migration: it feeds the base branch's configurations to the pull request's head. CI does reveal a missing upgrader, which appears as `rejected` at the `live` stage with an error about reading or upgrading state. Reviewers pair each finding with the declared change by resource type and path, then report whatever remains unmatched. REVIEW.md gives this guidance for reading the `breaking-changes` job.